**The fallback credit token is stateless**

The fallback credit token is the value in `stop_details.fallback_credit_token` that a Claude API refusal can return (beta) for a retry on another model. Outside message threads it is stateless, meaning that the API stores nothing about it. There is no endpoint that reads a token and none that revokes one. Token counting doesn't accept it either: it rejects the token field.